# Design note: where authentication happens in the Anthropic PHP SDK

This note records how credentials interact with the customization points of the Anthropic PHP SDK for the Claude API.

**Signing comes last.** Middleware is custom code wrapped around each HTTP request, and each piece receives a `$next` closure that runs the rest of the chain and sends the request. Access-token refresh, along with signing or authorizing requests to cloud platforms, takes place inside the innermost `$next`. A middleware that adds a header is therefore safe: the signature is applied after the modification.

**Repeated sends.** A middleware may call `$next` once to forward, several times for follow-ups such as a custom retry, or not at all when it returns its own response, a cached one for instance. Each call to `$next` signs the request again. The SDK's built-in retries also rerun the middleware, because the chain executes once per HTTP attempt within the retry loop.

**Header overrides have limits.** A value in `RequestOptions::with(extraHeaders: [...])` replaces the matching header, even an SDK default. Some headers don't follow that rule. With a token that comes from a CLI sign-in or Workload Identity Federation, for example, `Authorization` is set by the SDK.

**Undocumented endpoints stay on the client.** There is no need to build a separate HTTP call and reproduce credentials by hand. The generic request method retains authentication, retries and the other client features:

```php
$client = new Client();

$response = $client->request(
    method: 'post',
    path: '/undocumented/endpoint',
    query: ['dog' => 'woof'],
    headers: ['useful-header' => 'interesting-value'],
    body: ['hello' => 'world']
);
```